A university's IT group exposes its course-scheduling MCP server to Claude Enterprise through an MCP tunnel. The campus identity provider is old: applications can't sign themselves up with it, and an administrator creates every client by hand.

Whether the group has extra work depends on what that identity provider, the OAuth authorization server, supports. There are two ways to avoid a manual registration: dynamic client registration, and Claude's OAuth client, which uses a Client ID Metadata Document. If the authorization server supports neither, the group needs its own OAuth client. Creating one takes three actions:

1. Register the client with the authorization server.
2. Set its callback URL to `https://claude.ai/api/mcp/auth_callback`.
3. Record the client ID.

The registration happens on the campus authorization server, so its administrator should be given the callback URL exactly as written above.